**Checklist before turning on prompt caching for Claude Sonnet 5.5**

Prompt caching bills two operations, writing prompt content into the cache and reading it back on later requests. Run through these checks for Claude Sonnet 5.5 (`claude-sonnet-5-5`).

1. **Is the content long enough?** Claude Sonnet 5.5 needs at least 512 tokens. A 300-token instruction block falls below the minimum cacheable length, while a 20,000-token product manual clears it.

2. **Do you have the rates?** Ordinary input costs $2 per million tokens (MTok) and output costs $10. A 5-minute cache write costs $2.50/MTok, a 1-hour cache write costs $4/MTok, and a cache read costs $0.10/MTok.

3. **Will the content be reused?** For the 20,000-token manual, sending it uncached costs $0.04 each time. Writing it costs $0.05 with the 5-minute cache or $0.08 with the 1-hour cache, and each read costs $0.002. A write that is never read costs more than plain input.

4. **Does your cost spreadsheet assume one read rate for every model?** No single percentage is correct:
   - Claude Sonnet 5.5, Claude Sonnet 5.6, Claude Opus 5.5, and Claude Opus 5.6 charge 5% of the base input price.
   - Claude Fable 5.1, Claude Fable 5.2, Claude Mythos 5.1, and Claude Mythos 5.2 charge 2.5%.
   - The general rate for other models is 10%.

   Applying 10% to Claude Sonnet 5.5 gives $0.20/MTok, twice the real figure.

5. **Could the work run as a batch?** The Batch API is a separate price lever that takes 50% off both input and output on Claude Sonnet 5.5.